A developer inherits a smart-home assistant that turns device controls on and off during a chat as devices connect. The code dates from an early preview of the Claude API capability, and its header and message blocks match nothing in current examples.

Those earlier previews of mid-conversation tool changes used a different beta header and different block shapes, and both are deprecated. The feature is still in beta, with two current headers: `inline-tools-2026-09-15` (by value or by reference) and `mid-conversation-tool-changes-2026-07-01` (by reference, and the only one on Bedrock Mantle and Vertex). The blocks are `tool_addition` and `tool_removal`, placed in a system message appended to `messages[]`. A removal in Python looks like this:

```python
{"role": "system", "content": [
    {"type": "tool_removal", "tool": {"type": "tool_reference", "name": "get_weather"}},
]}
```

A removal must sit immediately before an assistant message or last in `messages`. Claude Sonnet 5.6 supports the feature; Claude Sonnet 5 does not.